Swapping out the component that puts Claude requests on the network happens at client creation in the Anthropic SDKs, and the setting's name depends on the language:

| SDK | Setting |
| --- | --- |
| Python | `http_client` |
| TypeScript | `fetch` |
| C# | `HttpClient` |
| Go | `option.WithHTTPClient()` |
| Java | `ClientOptions.builder().httpClient()` |
| PHP | `requestOptions: ['transporter' => $httpClient]` |

Each of these replaces the SDK's HTTP client with yours. Ruby has no row because its SDK doesn't allow the replacement, offering a `proxy` option on the client constructor.